# Cheat sheet: three ways to parse Claude's streamed tool arguments

In a Messages API stream, each `content_block_delta` event updates the content block at its `index`, and the `type` of its `delta` says how. The types include `text_delta` (field `text`), `thinking_delta` (field `thinking`), `signature_delta` (field `signature`) and `input_json_delta` (field `partial_json`). The last one feeds the `input` of a `tool_use` block. Its fragments are partial JSON strings, for maximum granularity, although the finished `tool_use.input` is always an object.

| Approach | How it works | Fits when |
|---|---|---|
| Accumulate, then parse | Join the `partial_json` strings and parse at `content_block_stop` | Only the finished arguments matter |
| Partial JSON library | Use a library such as Pydantic that parses incomplete JSON | A direct API integration does its own parsing |
| SDK streaming helpers | Let the Anthropic SDK do the parsing | The application already uses a client SDK |

**Default choice.** Anthropic recommends the client SDKs for streaming mode. Building directly on HTTP is possible, and it means handling the server-sent events yourself.

**Live previews.** The helpers in the Python and TypeScript SDKs also give access to the parsed `input` incrementally, as it streams. That suits an interface that displays arguments while Claude is still producing them.

**Strict tools.** The input of a strict tool call might come all at once at the end of the call, so none of these approaches guarantees a gradual preview for it.

**Execution.** Parsed arguments alone don't authorize a run. Execute the tool only when the stop reason is `tool_use`.